"Auto model for unified Chat and Cowork" is the setting that turns on the model router in unified Claude, a beta feature for Enterprise plan organizations. Find the setting, choose "Default for whole organization" or choose "Default for specific roles" and select custom roles, then save. Turning it on gives members access to Haiku 5.5, Sonnet 5.5, and Opus 5.5 in the unified Claude experience, overriding model and effort entitlements on those models for the role or organization. Other models and Claude Code keep their entitlements.